When colleagues in a Slack thread argue over two dips in signups, a number can settle the debate. Someone in the metrics channel can post `@Claude show signup growth by week for the last quarter, and explain the two dips people were debating above.` This is an on-demand chart request to Claude Tag, answered once in that thread. For metrics stored in a data warehouse, the channel must be connected to that warehouse so the query can run.